Admins of a Claude Console organization can be removed, or lose their admin role, through automation that mirrors membership from elsewhere. The risk arises when a script that copies members and roles from an identity provider, HR system or similar system holds an Admin API credential allowed to manage admins (to invite them, grant the role, or change or remove them). In that case, review the script's handling of admin accounts.